To let exactly one Azure managed identity exchange its Microsoft Entra token for Claude API access, match on its object ID written out in full. A Workload Identity Federation rule offers two equivalent places for that value, and a rule created through the Claude Console wizard has both populated:

```json
"match": {
  "subject_prefix": "<FULL_OBJECT_ID>",
  "claims": { "oid": "<FULL_OBJECT_ID>" }
}
```

One is `subject_prefix`, which compares against the token's subject. The other is the exact-value match `claims.oid`.